**Where in the event does `estimated_tokens` live? I need a test fixture.**

*I'm mocking Claude API streams for unit tests and can't tell whether the field is top-level.*

It's nested inside `delta`, next to `type` and `thinking`. When you send the `thinking-token-count-2026-05-13` beta header (the feature is in beta), a `content_block_delta` event that carries an estimate has this form:

```sse
event: content_block_delta
data: {"type":"content_block_delta","index":0,"delta":{"type":"thinking_delta","thinking":"","estimated_tokens":150}}
```

The delta type is still `thinking_delta`, and here its `thinking` string is empty. The `150` means roughly 150 reasoning tokens since the last estimate. Add a second fixture in which `estimated_tokens` is `null`, because that's the value on an event with no estimate. If your tests name a model, note that models other than Claude Opus 5.6 and Claude Sonnet 5.6 send no estimates with `display: "summarized"`.